To drop one passage from a recorded video, a user can tell Claude "cut the part where I talk about pricing." Tella's listing in the Claude marketplace gives this sentence as an example and says that Claude finds the passage and removes it. The capability is called editing by transcript, and it is one of the key features of the Tella connector, which brings a Tella video library into Claude.